**`git config --global` and marketplace clones in Claude Desktop on 3P**

Settings made with `git config --global` are skipped when Claude Desktop on 3P clones a git plugin marketplace, a repository holding a `marketplace.json` catalog of Claude plugins. The clone reads git's system-level configuration only. One step behaves differently: for an entry whose `credentialKind` is `"userGit"`, which uses the credential from the user's git credential helper, the separate credential lookup reads both the system-level settings and those made with `--global`.